Porting a small program across systems languages touches several toolchains, and a Claude Managed Agents (beta) agent in a `cloud` environment has them without installing anything. For dependencies in Go, it uses Go modules with Go 1.27. For Rust, Cargo works with the stable toolchain from rustup. For a C or C++ version, it can drive the build with Ninja, CMake or make and compile with either Clang or GCC 13.